**Worked example: reading a Cowork plugin's hooks file**

Anthropic's knowledge-work-plugins repository contains the cowork-plugin-management plugin, whose create-cowork-plugin skill includes a component-schemas reference. That reference places a plugin's hooks in `hooks/hooks.json` and gives this example:

```json
{
  "PreToolUse": [
    {
      "matcher": "Write|Edit",
      "hooks": [
        {
          "type": "prompt",
          "prompt": "Check that this file write follows project coding standards. If it violates standards, explain why and block.",
          "timeout": 30
        }
      ]
    }
  ],
  "SessionStart": [
    {
      "matcher": "",
      "hooks": [
        {
          "type": "command",
          "command": "cat ${CLAUDE_PLUGIN_ROOT}/context/project-context.md",
          "timeout": 10
        }
      ]
    }
  ]
}
```

The top-level keys are event names, and each holds an array of entries made of a `matcher` string and a `hooks` array. `PreToolUse` fires before a tool call executes. Its entry here matches `"Write|Edit"` and runs a prompt hook, with a timeout of 30, that checks the file write against project coding standards. `SessionStart` fires when a session begins. Its entry has an empty matcher and runs a command hook, with a timeout of 10, that prints the plugin's project context file.

The path in that command starts with `${CLAUDE_PLUGIN_ROOT}`, the variable for the plugin directory. The same variable appears in the skill's rules for legacy commands (Markdown files in `commands/`), which say to use it to reference plugin files portably. Those rules also say that a command is an instruction for Claude rather than a message for the user, so it is written as a directive.

Command hooks report their verdict as JSON on stdout, with a `decision` and a `reason`:

```json
{
  "decision": "block",
  "reason": "File write violates naming convention"
}
```

Three decisions are possible: `approve`, `block` and `ask_user`, the last of which asks for confirmation.